**Asana subtask and dependency endpoints**

`POST /tasks/{task_gid}/subtasks` is the Asana REST API call that creates a subtask under a task, and the new subtask inherits the parent's workspace. Dependencies have their own calls, as listed by the asana-api skill in Anthropic's claude-tag-plugins repository:

```
POST /tasks/{task_gid}/addDependencies
POST /tasks/{task_gid}/addDependents
```

The first takes `dependencies` in its `data` body and the second takes `dependents`, both given as task gids (Asana's string identifiers). Their counterparts are `removeDependencies` and `removeDependents`.